**Comparison: practice settings in the ip-legal cold-start interview**

The IP Counsel plugin (ip-legal) in Anthropic's claude-for-legal repository learns a user's practice through its cold-start-interview skill. That skill tells Claude to ask about practice setting once, early in Part 0, so that the approval matrix in Part 4 branches correctly. The approval matrix is the table that says who must approve, or be consulted on, each kind of letter.

Five answers are offered, and each one leads to different questions.

| Setting | What the interview asks |
|---|---|
| Solo / small firm (no hierarchy) | When the user calls in outside counsel or a colleague for a second opinion |
| Midsize / large firm | The approval chain, partner sign-off thresholds, and who approves assertion letters |
| In-house | The approval matrix, who the GC (general counsel) is, and when something goes to the business or to outside counsel |
| Government / legal aid / clinic | Supervision structure and any restrictions on the practice |
| "My practice doesn't fit any of these" | An adapted interview |

In-house, midsize and large-firm users end up with a formal approver chain for each letter type. A solo or small firm without a hierarchy gets something different, because the skill skips or reframes the internal chain. Approvals there map to "consult" rather than "route for approval," and the approval table lists consult triggers in place of internal approval levels.

The fourth option splits in two. Legal aid and clinic users get supervision-model questions: who supervises, and when a matter goes up to the supervising attorney. For government users the questions are adapted to the approval chain inside the agency or office.